The Brightline Motion seed memory in Deal Desk, Anthropic's Claude Managed Agents workshop sample, shows how a deal can die after the letter of intent (LOI). In this fictitious 2025 case, the LOI for a robotics integrator with $61M in revenue was signed at 10.1x, and the buyer walked at the confirmatory stage. ERP and MES integration had been scoped at 6 months, but vendor quotes came back at 14-18 months. The synergy case evaporated, leaving a $1.8M dead-deal cost.